**Why can't my Claude API request end on an assistant turn that holds only thinking?**

*New to this. A hard question hit `max_tokens` while Claude was still thinking. I appended the partial reply and called again, hoping it would carry on.*

```text
messages.{i}: The final block in an assistant message cannot be `thinking`.
```

The request now ends with an assistant message whose last block is thinking, which often comes from a response that was cut off, as yours was. The API answers with a 400 `invalid_request_error`. There are two fixes:

1. Add a `user` message after the assistant message.
2. Remove the cut-off message and resend with a higher `max_tokens`.

Thinking and text share the `max_tokens` limit, so a value sized for the answer alone is often too small.